Selecting the model for a Claude API request in Java can be done with a named constant while the request parameters are being built. The Anthropic SDK for Java provides such constants, for example `Model.CLAUDE_OPUS_5_6`, on the `Model` class in the package `com.anthropic.models.messages`.

```java
MessageCreateParams params = MessageCreateParams.builder()
    .maxTokens(1024L)
    .addUserMessage("Hello, Claude")
    .model(Model.CLAUDE_OPUS_5_6)
    .build();
```

The builder method that receives the constant is `.model(...)` on `MessageCreateParams.builder()`.